**Worked example: a camera control panel with the Zoom Video SDK for Web**

Suppose a developer is building a panel that lists participants and offers camera options. The method names come from the navigation guide in the Zoom plugin for Claude; `client` is the `VideoClient` and `stream` is the media `Stream`.

```js
const stream = client.getMediaStream();
const users = client.getAllUser();
const cameras = stream.getCameraList();
const hd = stream.isSupportHDVideo();
stream.switchCamera(cameraId);
stream.requestFarEndCameraControl(userId);
```

The list comes from `getAllUser()`, with `getCurrentUserInfo()`, `getSessionInfo()`, `getUser(userId)` and `getSessionHost()` for detail; the last two can return `undefined`. Roles are read through `isHost()`, `isManager()` and `isOriginalHost()`. Row menus can map to the host controls `makeHost(userId)`, `makeManager(userId)`, `revokeManager(userId)`, `removeUser(userId)`, `changeName(name, userId?)` and `reclaimHost()`.

To decide which options to show, the panel queries `isSupportHDVideo()`, `isSupportMultipleVideos()`, `isSupportVirtualBackground()`, `getVideoMaxQuality()` and `getMaxRenderableVideos()`. Its buttons call `startVideo(options?)`, `stopVideo()`, `switchCamera(cameraId)`, `getActiveCamera()`, `mirrorVideo(enable)`, `updateVirtualBackgroundImage(img)`, `spotlightVideo(userId)` and `screenshotVideo(userId?)`, which returns `Promise<Blob>`.

PTZ (pan-tilt-zoom) control uses `controlCamera(option)`. The far-end methods `requestFarEndCameraControl`, `approveFarEndCameraControl` and `declineFarEndCameraControl` each take a `userId`. Custom effects rely on processors: `createProcessor(params)`, `addProcessor` and `removeProcessor`, with the checks `isSupportVideoProcessor`, `isSupportAudioProcessor` and `isSupportShareProcessor`.

Later additions need no new object, since the same `stream` carries annotation (`startAnnotation`, `stopAnnotation`, `getAnnotationController`, `canDoAnnotation`) and phone functions (`inviteByPhone(country, phone, name)`, `cancelInviteByPhone`, `hangup()`, `isSupportPhoneFeature()`).